A Sponsor, in the Model Context Protocol (MCP) proposal process defined by SEP-1850 (accepted 2025-11-28), is a Core Maintainer or Maintainer who champions an SEP through the review process. The Sponsor reviews the proposal and gives constructive feedback, requests changes based on community input, and makes sure that quality standards are met before the proposal advances. An SEP is a proposal stored as a markdown file in the MCP specification repository.